# Design note: time limits for transparency log alerting

Monitoring for the Access Transparency transparency log (beta) should separate conditions that need patience from those that need a person. This note assumes scheduled runs of `axt-verify`, Anthropic's open-source verifier. A checkpoint is the signed statement that commits to all log entries so far.

| Condition | Limit | Action |
|---|---|---|
| Inclusion proof returns `404` for an event just served | One day | Retry after a short delay, then escalate |
| Event pending in `run` (index beyond the latest checkpoint) | 24 hours after first seen | Exit status `1` |
| Log endpoints return `404`, exit status `3` | A few days after the Activity Feed first shows an Access Transparency event | Escalate |
| Planned signing-key rotation | Announced at least 30 days ahead | Prepare before the switch date |

**Why waiting is allowed.** An event can be served moments before its covering checkpoint appears. Likewise, no log exists until Anthropic records the organization's first Access Transparency event, so early `404` responses are expected. The few-days limit applies whether or not that first event carries a `transparency_log_leaf_index`.

**Rotation.** The announcement and switch date appear in the published key fingerprints. A verifier of your own that pins those fingerprints needs the new fingerprint and its switch date beforehand. One that holds the key set locally fetches the set again on meeting a signature with a key hash it lacks.

**No grace period.** Some conditions produce status `1`, a verification failure, as soon as they are seen. One is an event within the run's window that differs from an earlier record: other leaf bytes, another index, or a lost index. Another is an activity `id` found at two indices, or twice at one index with different content, in a single run or `events FILE` input.